Claude Opus 5 has thinking on by default. A Claude Java SDK request that never calls `.thinking(...)` runs adaptive thinking, the mode in which Claude decides dynamically when and how much to think, just as if `ThinkingConfigAdaptive` had been sent. This is a change from Opus 4.8 and Opus 4.7, on which leaving the call out meant no thinking at all.